**Switching off one company-deployed server in Claude Code**

Priya is a backend developer whose company deploys several MCP servers (connections that give Claude Code extra tools) through `managed-mcp.json`. One of them, named `filesystem`, is a tool she never wants running in her sessions. She did not add it herself, so she isn't sure she can stop it.

The Claude Code setting `deniedMcpServers` handles this. An entry in managed settings or in user settings blocks a matching server that Claude Code loads itself. That reach includes servers from `managed-mcp.json`, servers from `managedMcpServers`, and the claude.ai connectors that Claude Code fetches on its own.

Priya puts the entry in her user settings file, `~/.claude/settings.json`:

```json
{
  "deniedMcpServers": [
    { "serverName": "filesystem" }
  ]
}
```

An administrator who wanted the same block for everyone would place the entry in managed settings.